The Foundation tools of the Litera connector for Claude are six tools with the `foundation__` prefix. The connector also has two `foundation365__` tools and one `foundation_finance__` tool. All of them require the matching Litera Foundation products. Their exact names are:

```
foundation__nl_search
foundation__get_table
foundation__get_client_by_id
foundation__get_matter_by_id
foundation__get_packet_by_id
foundation__get_person_by_id
foundation365__list_clients
foundation365__search_matters
foundation_finance__search_foundation_finance
```